macOS, Linux and Windows 10+ all come with `curl` and `tar` out of the box, according to the instructions for onboarding a Code-with-Claude Makers Cardputer, and that makes a fallback possible when `git` is missing. In that case Claude is directed to leave `git` uninstalled and to fetch moremas/build-with-claude as a GitHub tarball (an archive download of the repo). The fallback belongs to the first step of the `/maker-setup` slash command, part of the cwc-makers plugin in anthropics/claude-plugins-official.